A travel-booking site has a TypeScript backend on AWS, and its developer wants Claude to draft itinerary emails using the company's AWS permissions and billing. The open question is which npm package provides a client for that.

The service is Claude Platform on AWS, which Anthropic operates and which uses SigV4 request signing, AWS IAM and AWS Marketplace billing. Its TypeScript client comes from `@anthropic-ai/aws-sdk`:

```bash
npm install @anthropic-ai/aws-sdk
```

The client is a default import, named `AnthropicAws`:

```typescript
import AnthropicAws from "@anthropic-ai/aws-sdk";

const client = new AnthropicAws();
```

Constructing it without arguments relies on two environment variables, `AWS_REGION` for the region and `ANTHROPIC_AWS_WORKSPACE_ID` for the Claude workspace, and neither has a fallback. From then on the booking backend uses the client as it would the regular Anthropic one, calling `client.messages.create(...)` with a bare model ID such as `claude-opus-5-6`.